**Q: When I save Claude's tool-requesting turn to the history, is storing just its text enough? Python SDK, working from Anthropic's customer support chatbot.**

A: Store the full content. Anthropic's customer support agent guide checks whether the last content block has type `"tool_use"`, meaning that Claude wants a tool run. If so, the app runs the tool named in `tool_use.name` with the arguments in `tool_use.input`, then saves everything Claude returned as an assistant message:

```python
if response_message.content[-1].type == "tool_use":
    tool_use = response_message.content[-1]
    result = self.handle_tool_use(tool_use.name, tool_use.input)
    self.session_state.messages.append(
        {"role": "assistant", "content": response_message.content}
    )
```

Two steps remain. The app appends the tool's output as a `"user"` message containing a `tool_result` block, and it calls the API again with the updated history. The text of that second response is what the customer sees.